Priya maintains a Python assistant for a bike repair shop, built on Claude through Amazon Bedrock. It can already tell the current time. She wants it to set pickup reminders too, and she fears the first tool's complicated setup must be repeated.

It doesn't. The Claude Academy course "Claude with Amazon Bedrock" shows that once the tool use foundation exists, a new tool takes two steps. First, she adds the tool's JSON schema, which describes its parameters and their types, to the tools array sent to Claude:

```python
tools=[
    get_current_datetime_schema,
    set_reminder_schema
]
```

Second, she adds a case for the tool's name in the routing function, the code that runs whichever tool Claude asks for:

```python
elif tool_name == "set_reminder":
    return set_reminder(**tool_input)
```

Each later tool follows the same two steps.